Handing off independent tasks and stepping in only when one requires attention is a working style that Claude Code supports directly. You dispatch background sessions, keep an eye on each one's state, and attach to any session that needs you. The screen built for this is agent view, a research preview opened with `claude agents`.